The general counsel of a small hardware company opens a deadline report and finds that several foreign patents and one old trademark sit apart from the dated items. The report came from `/ip-legal:portfolio --report`, part of the portfolio skill in the ip-legal plugin of Anthropic's claude-for-legal repository, and those assets fall into two sections.

Agent-managed assets, those handled by a foreign associate or outside counsel, are listed with an instruction to confirm directly with the local agent. Where no local agent is recorded, the line says to add one with `--update`.

Unknown assets are listed with the missing field that prevents computing a deadline:

```
  [Asset ID] — missing [field]; cannot compute deadline
```

The report directs him to confirm these with the IP management system, USPTO TSDR or the relevant registry before relying on the report.